A marketer who has just joined Anthropic finishes a short launch email and wonders whether something that small can go straight out. It cannot. Anthropic's legal team reviews each blog, landing page, email or other piece of collateral before it is publicly released, so the email goes into the review queue like everything else.

Timing matters too. Anthropic's post "How Anthropic employees use Claude Tag," dated August 28, 2026, explains that in the days leading up to a product launch the marketing team can queue up dozens of different assets for review on a tight deadline. Those launch assets arrive on top of all the other marketing collateral already flowing through the queue. That load is the background for the dedicated Slack channel where Claude Tag, which brings Claude into chat tools like Slack, examines every marketing asset first.